Interleaved thinking is stable on seven platforms. The feature lets Claude reason between tool calls, and it is offered on:

1. Claude API
2. Amazon Bedrock
3. Amazon Bedrock (bedrock-runtime)
4. Claude Platform on AWS
5. Claude Models on Google Cloud (Anthropic managed)
6. Claude Models on Google Cloud (Google managed)
7. Microsoft Foundry

One caveat applies to all seven: Claude Opus 4.5 and Claude Haiku 4.5 interleave only with the beta and the deprecated extended thinking.